**`claude --add-dir ../lib agents --json` dies with "unknown option". Does flag order actually matter in Claude Code?**

For two flags it does. Keep `--add-dir` and `--mcp-config` after the word `agents`. Placing either one before it makes `claude agents --json`, the command that prints sessions as a JSON array, fail with an `unknown option` error. Reorder your command like this:

```bash
claude agents --json --add-dir ../lib
```

Three other configuration flags are flexible: `--settings`, `--setting-sources`, and `--plugin-dir` can go on either side of `agents`. The `claude agents` command belongs to agent view, Claude Code's screen for background sessions, which is in research preview.